**New to the Claude API. How do I work out which thinking blocks the next model can read, so I can filter out the rest before switching?**

You don't have to. Each `thinking` block's `signature` records the model that produced it, and the Claude API checks whether the current model reads that model's blocks. It leaves out the unreadable ones by itself instead of rejecting the request. Send every model the same `messages`, thinking blocks included. There is exactly one exception, and it concerns a different kind of message: for a model that doesn't accept mid-conversation `role: "system"` messages, such as Claude Sonnet 5, omit those from its requests while keeping them in your stored history. Filtering thinking blocks yourself only destroys reasoning that the original model could use later.